**I requested my Claude data on Friday and plan to download it Monday when I'm back at my desk. The emailed link will keep until then, right?**

No, it will have expired. The download link for a Claude data export lasts 24 hours from the time it's created. It may also work only once, so download the file right away instead of saving the email for later.

A missed window is easy to fix while your account is open: repeat the export by going to Settings > Privacy on the web app or Claude Desktop and clicking "Export data", and a new link will be emailed. The exception is a link sent because your personal account closed. That export can't be repeated.